# Design note: who should manage Identity & Access in Claude Enterprise

**Context.** Custom roles on Claude Enterprise plans are permission sets assigned to groups, and they apply to members whose role is "Custom." One of their admin permission areas, Identity & Access, controls the roles themselves, so its level needs a deliberate choice.

**What each level gives.** At "Can manage," a member can edit SSO, manage domains, edit the IP allowlist and session settings, create and edit groups and roles, and configure provisioning. At "Can view," the member can read the SSO and SAML configuration, verified domains, domain memberships, IP allowlist, session settings, group definitions, role definitions, and provisioning settings.

**The risk.** Editing roles includes editing one's own role definition. A role with Identity & Access set to "Can manage" can also turn on Owner access, something that otherwise only Owners and Primary Owners can do. It takes a few steps: go to Organization settings > Roles, open a role or click "Add role," turn on Owner access on the Permissions tab, and click "Save role."

Owner access is a beta permission that gives a custom role every admin permission of an Owner, though it does not match the Primary Owner role. Its purpose is to let a user have full admin access while custom roles still govern that user's capabilities, connectors, and models, which a built-in Owner skips. The consequence here is that a member who manages Identity & Access can expand their own access.

**Decision.** "Can manage" on Identity & Access is reserved for trusted security and IT administrators. People who only need to inspect the setup get "Can view," which shows the same pages and settings with every control disabled or read-only.